With the tool search tool in a Claude API request, `defer_loading: true` no longer keeps a tool out of reach, since search can locate a deferred tool and call it. A tool that is not yet available is therefore omitted from `tools` altogether. On the turn it becomes available, it is appended with `defer_loading: true` and announced by a `tool_addition` block in an appended `role: "system"` message (beta `mid-conversation-tool-changes-2026-07-01`). This route also keeps earlier `thinking` blocks valid on models with preserved thinking, such as Claude Fable 5.2, which check them against the recorded tool set.